Code that reads a Plugin's installation settings from Anthropic's Plugins API for Claude Enterprise can meet four named values: `auto_install`, `available`, `not_available` and `required`. The set is not closed, because the API passes along any value it has no name for yet exactly as stored. Each value states what a target, meaning the organization or an RBAC Group, holds for the Plugin. List Plugin Installation Settings reports it in the `installation_preference` field:

```json
"installation_preference": "auto_install"
```